A `model` override, passed inside an `agent_with_overrides` object at session create in Managed Agents (beta), determines that session's effort level. If the override includes `effort`, the session uses that level. If it leaves `effort` out, the session runs at the default effort level of the model named in the override, because the agent's own `effort` is not carried over.

```python
agent={
    "type": "agent_with_overrides",
    "id": "agent_abc123",
    "model": {"id": "claude-opus-5-6", "effort": "medium"},
}
```